**Anatomy of a manually cached system block (Claude API, TypeScript SDK)**

Manual cache control in Claude API prompt caching means marking individual content blocks with `cache_control`. It serves developers who want fine-grained control, whereas the top-level `cache_control` field caches the last cacheable block automatically. Writing the manual form correctly is a matter of three nesting levels.

**Level 1: the request.** `system` holds an array of blocks rather than a string.

**Level 2: the block.** Three keys are siblings here: `type: "text"`, `text` and `cache_control`.

**Level 3: the `cache_control` object.** It contains `type: "ephemeral"` and, when a lifetime is stated explicitly, `ttl` right beside it.

With nothing at level 3 except the type, the request reads:

```typescript
const response = await client.messages.create({
  model: "claude-opus-5-6",
  max_tokens: 16000,
  system: [
    {
      type: "text",
      text: "You are an expert on this large document...",
      cache_control: { type: "ephemeral" },
    },
  ],
  messages: [{ role: "user", content: "Summarize the key points" }],
});
```

TTL stands for time-to-live, the period for which a cache entry lasts. This request names none, so the default of 5 minutes applies. A lifetime of 1 hour takes one more key at level 3:

```typescript
cache_control: { type: "ephemeral", ttl: "1h" }
```

The word `type` occurs at two levels with different meanings. At level 2 it identifies the kind of content block (`"text"`), and at level 3 it belongs to the caching instruction (`"ephemeral"`). The `ttl` key accompanies the second one, inside the braces of `cache_control`, and is not written next to `text`.